A researcher preparing a report wants every figure to state what it shows, over what period, and where the numbers came from, and she needs both an image for slides and a vector file for the document. Two chartkit functions in the graphing skill (claude-tag-data-viz plugin, anthropics/claude-tag-plugins) do this. `finish(ax, title, subtitle, source)` applies the typographic frame: a left-aligned bold title, a muted subtitle and a small provenance caption. `save(fig, stem, formats, dpi)` writes `stem.png`, `stem.svg`, or both, and returns the paths.

```python
ck.finish(ax, title="What the chart shows", subtitle="scope or time range",
          source="source: where the data came from, date")
print(ck.save(fig, "out/report", formats=("png", "svg")))
```

Printing the return value shows which files were written.